# Four mistaken beliefs about Claude structured outputs, corrected

**"Claude picks the JSON layout."** The developer does. With structured outputs on Claude Platform, the request carries a JSON schema, and Claude's response conforms to it.

**"Nothing at all is kept under zero data retention."** Structured outputs have qualified eligibility for zero data retention (ZDR), and the qualification has two parts. First, although your prompts and Claude's outputs are not stored, the JSON schema is cached. That cache lasts up to 24 hours, and the period is measured from the schema's most recent use rather than its first. Second, restrictions apply to Covered Models.

**"Strict tool use has separate retention rules."** Strict tool use means setting `strict: true` on a tool. It runs through the same grammar pipeline as structured outputs, and the ZDR terms above cover it too. A request with a strict tool therefore has no stored prompts or outputs, has only its JSON schema cached for up to 24 hours since last use, and is subject to the same restrictions on Covered Models.

**"The feature is limited to Opus, Sonnet and Haiku."** Fable and Mythos models support it as well. Three Fable IDs qualify: `claude-fable-5`, `claude-fable-5-1` and `claude-fable-5-2`. Mythos has the parallel set, `claude-mythos-5`, `claude-mythos-5-1` and `claude-mythos-5-2`, along with `claude-mythos-preview`. Appearing on the supported list answers whether a model can use structured outputs; the ZDR restrictions for Covered Models are a separate matter to check for whichever model is chosen.